A team lead at a publishing house found a mod that adds editorial guidance to Claude's system prompt, and her editors want it. When each editor installs it, the hooks on `prompt.section` don't run.

A mod is a plugin that runs code inside Claude Code, and the built-in guard, `sec-default@builtin`, passes over a user's mod's hooks on that event by default. She doesn't want to lose the guard for everything else.

The fix is for the administrator to install the mod through managed settings so that it counts as the organization's own. Its hooks on those events then run, while the guard stays loaded for every other mod. Two points need planning. The mod turns on for everyone who receives those settings, editors or not. And if the administrator lists it in `prependPlugins`, `sec-default@builtin` must stay in that list, since leaving it out removes the guard.